# Onboarding quiz: monitoring who uses the Compliance API

**1. A teammate pulls data through the Claude Compliance API. Which activity type can show that?**
`compliance_api_accessed`. Most Compliance API calls emit one into the Activity Feed. Send them to your security information and event management (SIEM) system alongside other activity types, so that it holds who queried compliance data and when.

**2. Write the request that returns only those activities.**

```bash
curl --fail-with-body -sS -G \
  "https://api.anthropic.com/v1/compliance/activities" \
  -H "x-api-key: $ANTHROPIC_COMPLIANCE_ACCESS_KEY" \
  -H "anthropic-version: 2026-10-21" \
  --data-urlencode "activity_types[]=compliance_api_accessed"
```

**3. How do you name the credential that was used?**
In your client, select the activities whose `actor.type` is `api_actor` and read `actor.api_key_id`. The value attributes the access to one Compliance Access Key or Admin API key.

**4. The query returns nothing for a given afternoon. Was compliance data untouched?**
That cannot be concluded. Some calls, even ones that succeed, leave nothing in the feed.

**5. For activities performed by people, which field is the primary join key?**
`actor.user_id`, present along with `actor.email_address` when `actor.type` is `user_actor`. It is identical across all Compliance API endpoints and payloads and survives a change of email or display name. Email is the fallback for directory matching when a stable ID is unavailable.

**6. How long can these activities be retrieved, and does the other data match?**
Activity Feed records last 6 years. The other five horizons differ. Chat, file and project content follows the organization's claude.ai retention policy unless a user deletes it sooner. Local session transcripts default to 6 years, replaced by a finite custom period, or 30 days with HIPAA readiness enabled. Remote session transcripts and Claude Tag transcripts have no default period. Hard-deleted content is not retained.